**The Message Batch `id`**

The `id` of a Message Batch, such as `msgbatch_01HkcTjaV5uDC8jWR4ZsDV8d`, identifies one batch in the Claude Message Batches API and is what you need in order to poll it. Polling means checking the batch's status repeatedly until processing ends. There are two places to obtain the value: the response returned when the batch is created, and the list of batches.

```json
{
  "id": "msgbatch_01HkcTjaV5uDC8jWR4ZsDV8d",
  "type": "message_batch"
}
```